The status line that a Claude for M365 user sees while Claude thinks comes from a separate call to the model endpoint, distinct from the user's chat message. Summaries of long conversations are produced the same way, and so is the check on an entry before Claude saves it when memory is on. All three happen in every Office app, and they reach the endpoint that also receives chat messages. Claude for M365 calls of this kind are known as helper requests.